**Does the gateway behind our Claude Office add-ins have to speak the Anthropic API format?**

*We front Amazon Bedrock with our own LLM gateway. I assumed Claude for Excel and Word could only talk Anthropic-style requests, so we'd need a translation layer. True?*

No translation layer is needed if your gateway offers a native Bedrock pass-through. The Claude Office add-ins (Claude for M365, covering Excel, PowerPoint, Word, and Outlook) support the same three gateway API formats as Claude Code: `anthropic`, `bedrock`, and `vertex`. The default is `anthropic`.

Your IT team declares the format that the gateway uses by setting `gateway_api_format` in the add-in manifest. For your setup, the value is:

```
gateway_api_format: bedrock
```

The chosen format determines which endpoints the gateway has to expose to the add-in.